At a 3D-printing service, a Claude-based assistant handles customer orders using several tools. Some of its requests include the wait tool, and some tool results in the history carry a `status` field. The team wants to replay 10,000 past conversations overnight from a Go program, as cheaply as possible, to get a one-paragraph summary of each.

The low-cost route on Claude Platform is the Message Batches API, which runs Messages API requests asynchronously at 50% of standard prices. Tools generally work in a batch, but async tools do not. Two things fall under that ban: the wait tool, and a `status` on a `tool_result`.

Before calling `client.Messages.Batches.New` in the Go SDK, the program has to check every request for both. It leaves the wait tool out of the tool list and makes sure no `tool_result` sets `status`. A request that depends on either one can't go into a batch.